The maintainer of an open-source terminal chat client is reviewing a README pull request. A contributor wrote that the live typing mode "counts as zero retention, because the typed-out fragments are never stored."

The line needs correcting. The client uses event deltas, a beta feature of Claude Managed Agents (header `managed-agents-2026-04-01`) that previews response text. The preview events themselves are never persisted, but the data-handling terms are those of Managed Agents:

- **Zero data retention (ZDR):** not eligible, with one exception. Self-hosted Managed Agents under Legacy ZDR is eligible.
- **HIPAA:** not eligible, and this applies to all Managed Agents sub-features, event deltas among them.

These terms cover the endpoints `/v1/agents`, `/v1/sessions`, and `/v1/environments`. Both stream URLs that deliver previews sit under `/v1/sessions`. An accurate README would list the two statuses, keep the self-hosted exception, and note that session transcripts persist until deleted.